Server tools on the Claude API are tools that Claude runs internally. Claude executes the tool and folds whatever it returns straight into its response, and no additional user interaction is needed for that to happen. Client tools work differently: for those, the response carries `tool_use` content blocks, your own code runs each named tool, and your code sends the outcome back in `tool_result` blocks.